**Polling a Zoom user every 5 seconds for up to 5 minutes**

Five seconds between checks and five minutes in total are the default limits that the Zoom plugin's example code uses when polling for a new Zoom user's activation. The interval is the parameter `pollIntervalMs = 5000` and the ceiling is `maxWaitMs = 300000`. Polling ends early and hands back the user object once its `status` equals `'active'`; running out of time raises an error saying the user did not activate. The function, from the Zoom plugin in Anthropic's knowledge-work-plugins repository, is `waitForUserActivation`:

```javascript
async function waitForUserActivation(userId, accessToken, maxWaitMs = 300000, pollIntervalMs = 5000)
```